**Q: I'm new to Zoom's Video SDK on Windows. My guess is that I keep polling the SDK for the latest frame. Is that how raw video works?**

No, the SDK calls your code with each frame. The Zoom plugin's Raw Video Capture example, in Anthropic's knowledge-work-plugins repository, describes three steps. First, call `GetVideoPipe()` on a user and then `subscribe(resolution, delegate)`, passing an object that will receive the data. Second, each frame arrives in that delegate's `onRawDataFrameReceived(YUVRawDataI420*)` callback. Third, you process the frame by reading its three planes with `GetYBuffer()`, `GetUBuffer()` and `GetVBuffer()`. The subscription step looks like this in the example, where `capture` is the delegate:

```cpp
IZoomVideoSDKRawDataPipe* pipe = user->GetVideoPipe();
ZoomVideoSDKErrors err = pipe->subscribe(
    ZoomVideoSDKResolution_720P,
    capture
);
```